**What columns do I get in the Console's list of Managed Agents sessions? I'd like to spot the costly ones at a glance.**

Cost is right there in the list. The Sessions page of the Claude Console, at `platform.claude.com/sessions`, shows every Claude Managed Agents (beta) session in the workspace with six details:

- status
- agent
- token usage
- cost
- creator
- creation time

When a row looks expensive, select it to open the session viewer, the Console screen for inspecting what the agent did during that session. Only Developers and Admins can access the viewer, so you need one of those roles to go deeper than the list.